A maker of industrial robot arms gets support requests from factory engineers. The messages describe calibration drift, controller faults and wiring problems in dense technical language, and the company has a very long list of specialist queues. The developer had planned to use Claude Haiku 5.5 (`claude-haiku-5-5`) and wonders whether that plan fits such a demanding case.

Claude Haiku 5.5 suits ticket routing as the fastest and most cost-effective current model, but the larger Claude Sonnet model is the alternative for harder classification problems. Three conditions point toward it: the problem requires deep subject matter expertise, it has a large volume of intent categories (the labels a ticket can receive), or it calls for complex reasoning.

The robot maker meets at least the first two conditions, so its developer may opt for Sonnet, weighing that choice against cost, accuracy and response time.